**I only put `Read` in `allowed_tools`, so the agent can't touch anything else, right?**

No, that assumption is wrong for the Claude Agent SDK. The `allowed_tools` option (`allowedTools` in TypeScript) approves calls in advance. It doesn't define the full set of tools Claude can reach. Any tool in the session that you named in neither `allowed_tools` nor `disallowed_tools` remains callable.

What happens next depends on the call. If it needs approval, it falls through to the active permission mode, the global setting such as `default`, `dontAsk` or `bypassPermissions`. To keep a built-in tool away from Claude altogether, put its bare name in `disallowed_tools` (`disallowedTools` in TypeScript).